Dremio Cloud, a Claude marketplace listing for analyzing lakehouse data through Dremio's Model Context Protocol (MCP) server, names seven tools. In the order listed, they are `GetFailedJobDetails`, `BuildUsageReport`, `GetRelevantMetrics`, `RunSqlQuery`, `GetSchemaOfTable`, `GetTableOrViewLineage` and `SemanticSearch`. The listing shows these tools by name only, beneath its description of how the server gives AI agents access to enterprise lakehouse data.